**What values does `mode` take in `setMcpPermissionModeOverride()`?**

Three. In the TypeScript Agent SDK (v0.3.187 or later, streaming input mode only), this `Query` method tightens the permission mode for one MCP server's tools, and its second argument is one of these:

* `'default'`: Claude Code evaluates that server's tool calls the way Manual mode does.
* `'auto'`: the server's tool calls go through the auto mode classifier. Claude Code rejects this value when the classifier isn't available to the session.
* `null`: the override is cleared.

```typescript
const q = query({ prompt: messageStream });

await q.setMcpPermissionModeOverride("billing", "auto");
// Later: remove the override
await q.setMcpPermissionModeOverride("billing", null);
```

An override matters only while the session itself is in `bypassPermissions` or `auto` mode.